Setup fails for a developer at a furniture maker who is adding a new signing certificate to the link between Claude and the order-tracking tools. She checks what's registered and sees two entries. One has already expired, so she expected it to be ignored.

A Claude Enterprise MCP tunnel can have at most 2 certificate authorities (CAs), the certificates that sign the server certificate. The count covers every CA certificate that isn't revoked, and expired ones are included. At the limit, claude.ai shows "Limit of 2 certificates reached", or setup fails.

Revoking the expired CA takes it out of the count and makes room for the new one. A setup token, created by an Owner in claude.ai, lets the tunnel stack's setup component add, view, and revoke the tunnel's CAs.